**`OpenTelemetry.Context.Propagation` for raw HTTP calls to the Claude API**

`OpenTelemetry.Context.Propagation` is the namespace that provides `TraceContextPropagator` and `PropagationContext` in C#. The two types matter when code reaches the Claude API over raw HTTP or through another client instead of the Anthropic C# SDK. Used together, they inject the active span's trace context into the request headers, which links API spans to your traces.

```csharp
new TraceContextPropagator().Inject(
    new PropagationContext(Activity.Current?.Context ?? default, Baggage.Current),
    request,
    (carrier, key, value) => carrier.Headers.Add(key, value));
```